The key case in Claude Enterprise's leak response for research preview MCP tunnels applies when a Tunnels API key could be exposed. It starts after an Owner revokes the active keys. Each tunnel's **Beta token** then counts as exposed, so an Owner rotates it, which disconnects the tunnel clients using it, and contacts your Anthropic account team. A tunnel marked "This is a beta tunnel" goes through the beta tunnel steps, which archive it permanently. The case ends with a check of each tunnel.